# Questions and answers about AI Fluency for Scientists

*What is it?*
AI Fluency for Scientists is a course on Claude Academy, currently in beta. Its 40 lessons add up to roughly 3 hours, each takes between 2 and 7 minutes, and the majority are hands-on exercises in Claude. Finishing it earns no completion badge.

*Who should take it?*
Its audience is working life scientists in bench, computational or clinical roles. Prior experience with AI is not required.

*What does it say to do before giving an AI my work?*
Make a plan first. The plan covers how you and the AI will collaborate, along with rules for what data you feel comfortable sharing.

*What will I have built by the end?*
You come away with a workspace in which Claude already knows your research, an agent that locates new papers in your field and reports to you each week, and a benchmark of five tasks. An agent here means an AI that works toward a goal on its own.

*What is the benchmark for?*
It measures whether a new model is better at your own work. New models come out often, and the public scores that accompany them say little about the tasks a particular scientist does. A benchmark built from tasks that matter to you is a repeatable measurement, and it gives you an answer in minutes when a model is released.

*What happens if a new model does better on my benchmark?*
The course has you settle that in advance, by deciding what you will do once AI improves at the tasks you care about.